**Comparing or cross-checking known files from a command**

Checking that a project's TypeScript version matches, its dependencies are aligned and its build configuration is correct requires two files whose names are known in advance. A Claude Code slash command can hard-code both paths, as in `Review @package.json and @tsconfig.json for consistency`, and run without arguments. Spotting changes between two versions likewise needs more than one file in a prompt, as in `Compare @src/old-version.js with @src/new-version.js`. The command-development skill in Anthropic's plugin-dev plugin calls these static file references and multiple file references, both built on the `@` syntax.